**Q: If I reopen an old Haiku 4.5 chat on my Free plan, it keeps running on 4.5 because that's what it started with, right?**

No, the chat doesn't stay on its original model. On the Free, Pro, and Max plans, when you continue an existing Claude Haiku 4.5 chat after October 29, 2026, Claude responds using Claude Haiku 5.5. That is the date Anthropic removed Haiku 4.5 from the model selector on those plans in chat, Claude Cowork, and Claude Design.

The chat itself is still in your account, with nothing deleted. You can also switch to a different model at any time by clicking the model name next to the send button, and the new choice applies from Claude's next response.